`BetaFederationIssuer` is the object type that the Claude API's beta Get Federation Issuer endpoint returns. The object represents a registered external OIDC identity provider. A successful call to `GET /v1/organizations/federation_issuers/{federation_issuer_id}` responds with one such object, the one whose ID was given in the path. Making that call takes an OAuth access token with the `org:admin` scope; an Admin API key does not work.